While configuring settings through the Claude API, Ingrid, an administrator at a shipping insurer, enters a code for a geographic area. The request fails. She has seen the same code in a partner company's setup notes and wants to understand why it is refused for her.

Her error is `region_not_supported`, returned with HTTP status 400. The Claude API beta reference defines it as a request that names a region code that the control does not take from this organization. The condition is stated in terms of the control being set and of her own organization, so the partner's notes do not settle what her request may use.

To find the rejected value, Ingrid reads the error message, which names the field. The `details` field is a `BetaRegionNotSupportedErrorDetails` object containing `error_code: "region_not_supported"`.